Decision Tree Navigation, a skill in Anthropic's bio-research plugin, gives a five-step framework for use at each major branch point of a project:

1. Acknowledge the stuck point.
2. Step to Level 2, the strategic evaluation level, and evaluate with fresh eyes.
3. Consider what is newly possible in technology or knowledge.
4. Generate 3 alternatives.
5. Decide whether to troubleshoot more or pursue an alternative.